Building a custom API wrapper for a system whose vendor already offered an MCP server, because nobody looked, counts as the wrong answer. To guard against it, connection options are checked in rank order, and the search ends at the best one that works. Any option that gets skipped needs a stated reason, and the customer hears what the next option up would have given them. These instructions to Claude govern the seven-tier access ladder in the custom-connector skill of Claude for Manufacturing, a plugin from Anthropic.